**Subagent output and the token count in Claude Desktop**

When Claude works on something in Claude Desktop and subagents make model calls of their own, the output of those calls is counted together with the full output of every other model call made during the work. This way of counting arrived on 2026-12-10 with v19.9903.0. The managed configuration key whose count it changed is `inferenceMaxTokensPerWindow`, the per-window token maximum.